**If my agent blows through its budget, do I lose the session and the files it made in the sandbox?**

You don't lose them. A Claude Managed Agents (beta) session that reaches its budget, the spend cap set at creation, is paused instead of terminated. It goes idle and reports a `stop_reason` of `budget_reached`. Its history and its sandbox are preserved just as they are for any other idle session.

Since the session still exists, you can pick the work back up: changing or removing the budget resumes whatever the budget paused.